When a Zoom Meeting SDK app is deployed under a subpath, two things need verifying: the URLs the frontend fetches and the rewrites made by the reverse proxy. In any deployment the frontend has to be able to reach the endpoint that issues signatures, and proxying it on the same origin is the recommended arrangement. Both points belong to the routing and base path step of the Meeting SDK preflight runbook, part of the partner-built Zoom plugin in Anthropic's knowledge-work-plugins repository.